**`sessions->create` wants an `environmentID`. Where does that value come from in the PHP SDK?**

It is the ID of an environment, a Claude Managed Agents resource that you create separately. In PHP, call `$client->beta->environments->create` with a name and a config array:

```php
$environment = $client->beta->environments->create(
    name: 'my-dev-env',
    config: ['type' => 'cloud', 'networking' => ['type' => 'limited', 'allow_package_managers' => true, 'allow_mcp_servers' => true]],
);
echo "Environment ID: {$environment->id}\n"; // env_...
```

The returned `$environment->id` begins with `env_`, and you pass it as `environmentID: $environment->id` when starting a session. The recommended alternative to in-code creation is defining the environment in a version-controlled file and syncing it with the Anthropic CLI command `ant apply`; create it from PHP when you must provision programmatically.